**`servers` in `config/tunnel-client.yaml`: a Docker Compose extra**

`servers` is the list in `config/tunnel-client.yaml` where a Docker Compose deployment of a Claude Enterprise MCP tunnel names each route. It accompanies the route itself, which goes under `routes` in `config/mcp-proxy.yaml`.

```yaml
# config/mcp-proxy.yaml
routes:
  docs: http://docs-mcp.example.corp:8080
```

```yaml
# config/tunnel-client.yaml
servers:
  - name: docs
```

Deployments through Helm, Argo CD, or `kubectl apply` declare the route in their chart values instead, under `gateway.config.routes`.